**Q: We run a site where users upload their own content, and some of it may be copied from other people. What would we need in place for the DMCA safe harbor?**

The infringement-triage skill in Anthropic's claude-for-legal ip-legal plugin points to 17 U.S.C. § 512(c) when the accused is a service provider hosting user content. It lists these conditions: a designated agent, a notice-and-takedown procedure, no actual or red-flag knowledge, no financial benefit attributable to infringement the provider could control, and expeditious takedown on valid notice. A repeat-infringer policy is required as well. There is a limit to keep in mind: the safe harbor does not cover direct infringement by the service provider itself. The skill tells Claude to flag whether § 512(c) applies, as a threshold note for attorney review.